**`description` and `rubric` together in `user.define_outcome`**

`description` states the task in a Claude Managed Agents (beta) `user.define_outcome` event, and a `rubric` must accompany it. The required rubric takes one of two forms: `{type: "text", content}` carries it inline, and `{type: "file", file_id}` points to a file by its ID. The example below uses the file form for a spreadsheet task.

```json
{
  "type": "user.define_outcome",
  "description": "Build a DCF model for Costco in .xlsx",
  "rubric": { "type": "file", "file_id": "file_01..." },
  "max_iterations": 5
}
```